After a redesign, the team behind a running-club app registered a fresh OAuth app in the Claude Console and pointed the login button at it. Returning members who log in with their Claude accounts now land in empty profiles, while their old training logs sit under different accounts.

The cause lies in how signing in with Claude (beta) identifies people. Each OAuth app receives a different user identifier, `sub`, for the same person. A product that keys its accounts on `sub` sees one member as two users when two apps are involved, so two apps can lead to two accounts.

The team should keep sign-in on one production app for the life of the integration, making changes such as a new logo or homepage on that app.